Ngozi, a solutions engineer, has run the default board prep task five times and wants harder checks, especially one showing whether a style request survives into the next session.

The Chief of Staff breakout in Anthropic's agent-sdk-workshop repository suggests test prompts that she can type after starting `./workshop breakout chief-of-staff`. For the carry-over check, she enters "I prefer one-line bullets, not full sentences. Remember that." and then runs the agent again. The others cover different jobs:

- "Prep me for the Ironvane Freight Systems call on Thursday."
- "Draft a follow-up email to Morgan Lee after the Ironvane call assuming it went well."
- "What's the hardest board question I'll get tomorrow and what's my answer?"

The `memory` tool is enabled in the starting config, and removing it in `config.py` is the suggested way to see how much worse recall of preferences gets between runs.